Picture a self-hosted sandbox worker on Claude Models on Google Cloud (Anthropic managed) that polls for and acknowledges a work item, then gets HTTP 403 when it tries to fetch the agent's skills. Handling work items is authorized by `environments.processWork`, but that permission does not reach skills or sessions. The skill download requires `skills.get`. Reading the session and its events likewise requires `sessions.get`, and returning tool results requires `sessions.update`. Those are examples of the additional permissions involved in running a session.